# Twenty-five permissions, eight of them read-only

Google Cloud IAM controls access to Claude Models on Google Cloud (Anthropic managed). Each API route requires one permission, written in the short form `resource.verb`. Agents, sessions, environments and vaults together account for 25 permissions.

| Resource | Count | Verbs |
| --- | --- | --- |
| `agents` | 5 | `create`, `get`, `list`, `update`, `archive` |
| `sessions` | 6 | `create`, `get`, `list`, `update`, `archive`, `delete` |
| `environments` | 7 | `create`, `get`, `list`, `update`, `archive`, `delete`, `processWork` |
| `vaults` | 7 | `create`, `get`, `list`, `update`, `archive`, `delete`, `verify` |

The predefined role `roles/claude.viewer` receives two permissions from each row, `get` and `list`, for eight in total. The other 17 come only with `roles/claude.user` or `roles/claude.admin`.

Agents have the shortest mapping. `agents.create` authorizes `POST /v1/agents`, `agents.update` authorizes `POST /v1/agents/{agent_id}`, and `agents.list` authorizes `GET /v1/agents`. One permission, `agents.get`, serves both `GET /v1/agents/{agent_id}` and `GET /v1/agents/{agent_id}/versions`. Those three GET routes are the only agent routes that Viewer can call.

Sessions add `sessions.delete` for `DELETE /v1/sessions/{session_id}`. A session's events, resources and threads have no permissions of their own and fall under `sessions.get`, `sessions.update` and `sessions.archive`.

Environments and vaults each carry one extra verb beyond the session set: `environments.processWork` and `vaults.verify`. The routes under `/v1/vaults/{vault_id}/credentials` are divided among four vault permissions: `vaults.get`, `vaults.update`, `vaults.archive` and `vaults.verify`.

Some of these routes might not be available to a given organization.